**Which setting uses `"auto"`, `"tmux"`, `"iterm2"` and `"in-process"`**

The four strings `"in-process"`, `"iterm2"`, `"tmux"` and `"auto"` form the complete set of valid choices for one Claude Code setting, `teammateMode`. Spelling matters: `"iterm"` without the digit and `"inprocess"` without the hyphen are not on the list. When the value isn't valid, Claude Code displays a message that names the setting and lists all four options.

```json
"teammateMode": "in-process"
```